**Beginner question: I sent a bare IP to the Claude allowlist API and got back something ending in `/32`. Did it break?**

That's expected. The Admin API's IP allowlist endpoints (beta, `admin-ip-allowlist-2026-10-22`) normalize each range they store. Sending `203.0.113.5` saves `203.0.113.5/32`, `203.0.113.5/24` saves `203.0.113.0/24`, and `2001:DB8:0:0::/48` saves `2001:db8::/48`.

Send only one entry per network. Two entries that are the same network get a 400 with code `ip_allowlist_duplicate_range`, and `ip_range` identifies the network.

The response also carries `ip_ranges_version`, the value that identifies the list. It is determined by the ranges alone, so two identical lists share one version, and turning the allowlist on or off doesn't alter it.